**`toolPolicy` and approval for built-in web search**

`toolPolicy` on the built-in `websearch` entry of Claude Desktop on third-party (3P) can force an approval prompt before every search, including in Auto mode:

```json
"toolPolicy": { "web_search": "ask" }
```

Setting `WebSearch` to `"ask"` in `builtinToolPolicy` does the same. Either setting fits when users must read each query before it leaves the device. With no `toolPolicy`, Claude runs each search in the Claude tab without a prompt from version 19.9903.0 on. Outside Auto mode, a prompt can still appear if standing approvals are off or the user chose **Needs approval**.